**Which connector needs `graph.microsoft.com` and `*.svc.ms`?**

A network administrator preparing devices for Claude Desktop on third-party inference must allow `login.microsoftonline.com` whichever Microsoft 365 connector is chosen. The remaining hosts differ. If devices need only the connector host in addition, the deployment uses Anthropic's hosted remote connector. If they must also reach `graph.microsoft.com`, `*.svc.ms`, and the SharePoint and OneDrive hosts of the organization's tenant, the deployment uses the local connector, which runs inside the desktop app.